Stopping automatic credit purchases in the Claude Console takes three clicks on the Billing page, two of them on a control with the same label. The first click opens the settings, the next one is "Turn off," and the last is "Turn off" once more as confirmation. The feature being disabled is auto-reload, and the button for that first click is "Manage auto-reload" in the Credit balance section.